**Q: Our backend sends prompts, uploads files and starts batches on Claude Models on Google Cloud (Anthropic managed). I've always given services like this admin. Is that necessary?**

No, `roles/claude.user` (Claude User) covers that workload. This predefined IAM role holds everything in `roles/claude.viewer`, which means every read-only `get` and `list` permission on workspace resources, plus every other permission on workspace resources.

Examples of what it adds are `messages.create`, `messages.countTokens` and `environments.processWork`. Your backend's three jobs map to `messages.create`, `files.create` and `messageBatches.create`, and Claude User holds all three.

What `roles/claude.admin` adds on top is the set of permissions checked on your Anthropic organization, such as `usageAnalytics.list`. Sending prompts, uploading files and creating batches require none of those.